Access Transparency provides an organization with a Compliance API record showing access to its data by Anthropic personnel, limited to everything the feature covers. Companies that offer Enterprise Frontier Safeguards (EFS) to their customers follow a set of workspace-level rules for it. Where those rules differ from the general Access Transparency rules, or from the Access Transparency check in the EFS guide, the workspace-level version takes precedence. This holds on three platforms: Claude Platform, Claude Platform on AWS, and Claude Models on Google Cloud (Anthropic managed).